**Extended thinking has its own rules**

Extended thinking is a Claude Platform feature with a set of rules specific to it. These cover five areas: budgets, which models support the feature, interleaving, turn structure, and caching. A developer who adopts extended thinking in a Claude API application should work from its particular rules in each area, including a check that the intended model is supported.